**Q: I'm new to the Claude for Manufacturing plugin. When `supplier-quote-request` passes an awarded bid to `quote-build`, what does that handoff actually contain?**

It is a sourced outside-processing line, and the skill's bid-comparison reference gives this sample:

```
Outside processing — EH-RFQ-0912 line 1, black oxide
  Supplier: Example Finishing (VEND-5120), approved, single source
  Unit price: 3.10 USD at 50; 2.20 USD at 200 — bid SRC-2026-10-14-PN-4471-B-BO/VEND-5120/1, received 2026-10-22
  Tooling: none stated as required · Lead time: 5 working days from receipt of parts
  Valid until: 2026-12-21 · Awarded by Dana Whitfield, 2026-10-27
```

The sample opens with the RFQ line and the process. Next come the supplier with its vendor ID, approval status and single-source flag, then the unit price and currency at each quantity break, the bid reference and the date received. It ends with tooling, lead time from a named event (receipt of parts), the validity date, and who awarded it and when.